**Q: I cached the prompt on the first call, so the call that resumes the turn is guaranteed a cache hit. Correct?**

It isn't guaranteed. If you use the 5-minute prompt cache with Resumable Messages (beta on the Claude API), the cache can expire while a long response is still being produced. When that happens, the resuming request, which is the one that continues the turn, writes the prompt to the cache again, and you see a cache write where you expected a cache read.

Expiry is one cause of a repeat write. Another is prompt growth: earlier output can leave the last cache write outside the prompt caching lookback window. When you estimate the cost of turns with long responses, allow for the extra write.